**`authFlow` in a managed MCP server's `oauth` object**

Setting `authFlow` to `broker` inside the `oauth` object of a managed MCP server entry makes Claude Desktop on 3P sign in to that server through the OS identity broker, the built-in Microsoft sign-in component on Windows and macOS. The same object must also set `tenantId`, `clientId` and `scope`.

```json
"oauth": {
  "authFlow": "broker",
  "tenantId": "...",
  "clientId": "...",
  "scope": "..."
}
```

This works with commercial and Microsoft 365 GCC tenants only.